To benchmark their outcomes, find gaps in care and drive quality improvement, hospitals submit data to collections that gather standardized information on patients with a diagnosis, procedure or condition in common. These collections are called clinical registries. Their worth depends on the quality of what hospitals put in, a point Anthropic makes in "How Carta Healthcare gets AI to reason like a clinical abstractor," which says a registry has only as much value as the data feeding it.